**Q: For the bold label at the start of each trigger bullet in my Claude Code agent, something generic like "Normal usage" is fine, isn't it?**

No. The triggering guide in the agent-development skill of Anthropic's plugin-dev plugin lists "Normal usage" as a bad name because it is not specific, and it rejects "User needs help" as vague. That bold lead is the scenario name in the agent body's "When to invoke" list, and the guide wants a short noun phrase that identifies the type of situation. Its good examples are "User-requested review after a feature lands", "Proactive review of newly-written code", "Pre-PR sanity check" and "PR updated with new logic".